**Can Claude draw interactive charts right in its replies in Claude for Government, and can those charts reach the internet?**

It can when **Inline visualizations** is turned on in the admin portal's **Config** page. The setting is off by default and needs Claude Desktop 19.9903.0 or later. With it on, Claude can draw interactive charts, diagrams, and question forms in its replies without asking first.

The drawings run on the member's computer and can include links. By default they have no network access. The most they can reach is cdnjs, jsDelivr, unpkg, esm.sh, and Google Fonts, and each of those only if **Allowed network hosts**, the list of hostnames that tools may reach, allows it.